# Design note: a dashboard on Cowork OpenTelemetry events

**Goal.** Show what each user prompt caused in Cowork, using the events that Cowork monitoring (Team and Enterprise plans) exports to our OpenTelemetry collector.

**Coverage.** The collector settings take in all Cowork sessions that run on a user's computer in Claude Desktop. Code tab sessions fall outside them, so the dashboard will not show that activity. Cowork sessions in the cloud and chats in the unified Claude experience can report too, provided the collector satisfies the cloud requirements, which include being reachable from the public internet. Under certain compliance configurations, such as the HIPAA configuration, neither of those two sources sends events.

**Unit of display.** Each row represents one `prompt.id`. This UUID v4 attribute joins every event produced while Cowork processes a single prompt, which may span several API calls and tool runs. Opening a row filters events to that value.

**Ordering.** The primary sort is `event.timestamp`, and `event.sequence` settles only those events whose timestamps match. We rejected sorting by the counter alone. A session that stops, as when a task idles or Claude Desktop restarts, resumes under the same `session.id` with the counter started over. Values can thus repeat or drop within one session, which also rules out `session.id` plus `event.sequence` as a unique key.

**Trace links.** Third-party deployments can enable trace export through `otlpTracesEnabled`, a beta setting. Events emitted while a prompt is being processed then include `trace_id` and `span_id`, which connect them to the session's trace spans for end-to-end correlation. The dashboard shows a trace link only when both are present.